**How to keep a 5-minute prompt cache warm on the Claude API**

A prompt cache on the Claude API holds a request prefix so that later requests can read it at a lower price. When turns arrive further apart than the 5-minute cache lasts, a keep-alive request, one sent only to re-read the prefix, can stop it from expiring.

1. Leave the cached prefix unchanged.
2. Set this field in the keep-alive request body (fragment only):

```json
{"max_tokens": 0}
```

3. Send it every 4 minutes, counting from the start of the previous request.
4. Resend any keep-alive request that is refused.

In Anthropic's August 26, 2026 test cells on Claude Fable 5.1, each keep-alive request that got an answer refreshed the cache, and its response reported no output tokens.

Step 4 reflects what happened in the same model's tests with 45-minute pauses. Sessions that sent each keep-alive request a single time lost some of them to rate-limit refusals. The keep-alive figure Anthropic reports for that schedule comes from six other sessions, which resent a refused request within two seconds.

The technique is cheap on Claude Fable 5.1 because of its price structure. A cache read costs 0.025x the input price, while cache writes keep the standard multipliers. At launch prices that was $0.25 per million tokens to read, against $10 for input, $12.50 for a 5-minute write and $20 for a 1-hour write, with output at $50. Re-reading the prefix therefore usually cost less than the 1-hour cache's write premium. Pauses of 45 minutes were the exception: there the keep-alive requests cost more than the premium. Read prices differ by model, so check the one you run.